**An example prompt for plan mode in Claude Code**

Plan mode in Claude Code, where Claude explores but can't edit files, takes a prompt that describes a goal and what to investigate. One example:

```
I need to add WebP conversion to our image upload pipeline. Figure out where in the pipeline it should happen, whether we need new dependencies, and how to approach it.
```

Given this request, Claude reads relevant files, runs some web searches, and returns a plan of action.